If a task or a Code session attempts to start in a disallowed organization while other accounts are blocked, standard Claude Desktop reports it with a message that depends on the app version. From version 4.23118.0 up to but not including 6.6395.0, the text is "Couldn't verify your sign-in". That wording stands in for the message "Organization not allowed on this computer", which names the same problem.